Aisha keeps her test requests for a Claude coding prompt in a loose text note, one per paragraph, and her script has trouble reading them. A structured evaluation dataset, meaning the set of inputs used to test a prompt, solves that.

The prompt evaluation lesson in the Claude Academy course "Claude with Google Cloud's Vertex AI" uses a JSON array of objects. Every object carries a `"task"` property that describes what Claude should accomplish:

```json
[
    {
        "task": "Create a Python function to extract the AWS account ID from an ARN"
    }
]
```

The lesson's prompt handles Python, JSON and regex work for AWS, so its tasks are of that kind, and a full dataset has many more objects. Aisha can turn each paragraph of her note into one object with a `"task"` value.